**Which Cowork plugin covers people operations**

Someone who wants Claude Cowork to help with recruiting, onboarding a hire, reviewing performance, analyzing compensation or getting policy guidance should look at the Human Resources plugin. It is also where the `/performance-review` and `/people-report` skills come from, so a manager looking for either command in Cowork adds that plugin. Where an admin manages plugins, it may not be available yet.